The Claude Android app includes vision capabilities, which is Anthropic's term for real-time image analysis in the app. Users can supply material in two ways: by taking new pictures or by uploading files. Anthropic listed this feature when it announced the app on July 16, 2024, a launch that included access to Claude 3.5 Sonnet, and noted that the app works like Claude on iOS and the web.